**Letting Claude add alert rules**

A team running Anthropic's On-Call Kit may want Claude to create alert rules itself. That requires opting in, and conditions apply: each new rule is approved in the channel first, existing rules are never silenced, deleted or modified, `lessons.md` logs each write, and `STACK.md` notes the credential. ONCALL.md calls this mode the alert-editor extension. Without it, the default "human installs" mode keeps the kit fully read-only, with a person pasting what Claude drafts. In either mode a proposal is never prose; it arrives paste-ready as PromQL, Terraform, monitor JSON or UI steps.